Lena is a front-end developer building an internal dashboard for her company's Claude organization. She wants a tooltip for every reason that a security check can give for its result, and she needs the full list before designing them.

The data comes from the Compliance API call `GET /v1/compliance/organizations/{organization_id}/security_posture`. Each control in the response has a `status` field, which says why the control has its overall `rating`. There are 13 documented values:

- `attestation_not_enabled`
- `attested_accepted_risk`
- `attested_completed`
- `descriptive`
- `exceeds_baseline`
- `failed`
- `failed_check_accepted_risk`
- `matches_profile`
- `not_applicable`
- `not_attested`
- `not_evaluated`
- `passed`
- `review`

More values can be added, so Lena's dashboard needs a fallback beyond these 13 tooltips. When a control arrives with a `status` that the code doesn't know, it should count that control by its `rating`.